**Q: We keep skill files in S3, and the console won't accept my pre-signed links. Why? And how many skills can I add?**

The Enterprise Admin Console refuses a pre-signed Amazon S3 URL because that kind of URL holds an AWS access key ID. You can still serve a skill file from S3 to Claude for Microsoft 365, but the URL must have no key ID in it. An Amazon CloudFront URL is one example that fits. As for the count, you can list up to 200 skills under "Skill bundles". The add-in's own limits on skill downloads apply too. Long skill URLs and descriptions can also reach the console's 256 KiB limit on the whole configuration before you get to 200.